To mark a claude.ai project as belonging to cost code `CC-4410`, a Claude Enterprise organization attaches a key and value pair to it, with `cost_code` as the key and `CC-4410` as the value. There are two ways to apply the pair: directly in claude.ai, or programmatically with the Admin API. Such a label is called a project tag, and it is what the Usage and Cost Analytics API groups on in its beta reports by tag.